**Q: I finished setting up Claude Science about a minute ago, asked my first literature question, and Claude says it can't reach the database. Did I break something?**

Try a short wait before changing anything. When Claude can't reach a website or database right after Claude Science is set up, wait a few minutes and then start a new chat.

If the new chat has the same problem, consult the Claude Science troubleshooting page. It is also worth rechecking two settings from setup: **Allow plugin-listed web requests**, which lets Claude look things up on the websites that the plugins list, and **Use the internet while making files**, which Claude also needs in order to reach those websites.